Get Connector Usage, part of the Claude Enterprise Analytics API, returns `individual_auth_distinct_user_count` and `managed_auth_distinct_user_count`. In chats that the session counting change had reached, both fields left out users who used a connector. A fix reported as live on November 23, 2026 brought most of those users back for most organizations, so the fields can be higher or show a number in place of `null`. It applies to data for November 19, 2026 (UTC) and later and does not recount earlier days.